**Q: I want to change a section of the MCP spec. Do I pitch it to the Governance Working Group, since they cover the SEP guidelines?**

No. The MCP Governance Working Group never owns specification sections, and specification authorship is out of its scope. Changes to the Model Context Protocol itself go through the SEP process, the project's route for proposing changes, and through the relevant spec-producing Working Group. Take your proposal there. The Governance Working Group does steward the sep-guidelines content under `docs/community/`, which is governance documentation and not part of the protocol. It has one direct role with SEPs: it may sponsor a SEP that changes a governance process.